For a property management firm, Wei is coding a dashboard that shows the conversations in a shared maintenance mailbox. The opening screen needs a list of those conversations before anyone clicks into one.

In the Zoom Mail API these conversations are email threads, and one call lists them from a mailbox:

```
GET /emails/mailboxes/{email}/threads
```

Its operation ID is `list_email_threads`. Wei fills in `{email}` for the maintenance mailbox and sends the request to the base URL `https://api.zoom.us/v2`. The path carries no `{threadId}`, since it covers the mailbox's threads rather than one thread. It is also separate from `GET /emails/mailboxes/{email}/messages` (`list_emails`), which lists emails. The Zoom plugin's Mail reference in anthropics/knowledge-work-plugins records both, and it directs developers to the API Hub operation page for the exact scopes.